`$.session.load` is a call for mods (plugin code that extends Claude Code) added in version 2.1.333. Between turns, it resumes, clears, branches or rewinds the conversation. The release also added a `session.load` event, raised for `/resume`, `/clear`, `/branch` and `/rewind`, which a mod can veto, and a `session.state` event for busy, waiting and idle. Existing hooks on `*` or `session.*` hear both new events.

```
$.session.load
session.load
session.state
```